A fitness coaching backend has a bot that auto-merges every minor dependency upgrade, on the assumption that only major versions can break anything. One module also calls a public class deep inside the Anthropic Java SDK that a developer found through auto-complete and that has no documentation.

The Anthropic Java SDK (`com.anthropic:anthropic-java`) generally follows SemVer, the semantic versioning conventions, but two kinds of backward-incompatible change may be released as minor versions:

1. Changes to library internals that are technically public but not intended or documented for external use.
2. Changes that aren't expected to affect the vast majority of users in practice.

If the class in that module is one of those internals, it falls under the first exception, and a minor upgrade could change it. The team can move that code onto documented SDK functionality and run its tests before merging minor version bumps.